Between classes, a yoga studio owner has about twenty minutes for social media. She wants to see what people have said under her posts, check how the posts performed and draft next week's material, all without leaving her chat with Claude.

According to its Claude marketplace listing, the Saypage plugin lets users manage their Instagram comments, posts and insights from the conversation. The listing also says that it writes four kinds of content: Reels, captions, carousels and weekly content calendars. After adding Saypage to Claude, the studio owner could handle the management side in one conversation by asking about her comments, posts and insights. In the same conversation she could ask for a Reel, a caption for a class photo, a carousel or a calendar for the coming week.